**Does saying nothing mean closed?**

While trimming a provisioning script for a chess-analysis site, a developer deletes the network settings, reasoning that the web form started out locked down and the API probably does too. For Claude Managed Agents cloud environments (beta, header `managed-agents-2026-04-01`), which configure an agent's sandbox, the two starting points are opposites.

The Claude Console's creation form opens with **Limited** selected and nothing else allowed. An API create request that omits `networking` gets `unrestricted` mode: full outbound access, apart from a general safety blocklist. The field should therefore be set explicitly in every API request. This Python call matches the form's starting state, in which no hosts are allowed:

```python
environment = client.beta.environments.create(
    name="chess-analysis",
    config={
        "type": "cloud",
        "networking": {"type": "limited"},
    },
)
```